Nadia joined a logistics company on Monday and has been added to a dozen channels. She wants Claude's help with a delivery report, but she cannot tell which channel has the right tools connected. So far she has been guessing, posting a request and seeing whether it works.

Claude Tag offers a quicker check. The tools Claude can use differ from one place to another, so Nadia can ask Claude directly in the channel or DM she is in:

```
what can you access from here?
```

The question tells her what applies in that particular space. Because channels and DMs can differ, she asks it again when she moves somewhere else. She still chooses where to post by who the report is for, and she prefers the public channel when more than one place fits.